# The List API Keys endpoint and what it returns

An organization that uses the Claude API can retrieve its API keys with the List API Keys endpoint, `GET /v1/organizations/api_keys`. The full URL is `https://api.anthropic.com/v1/organizations/api_keys`. Results are paginated, which means that one call returns one page of keys, together with markers for reaching the neighbouring pages.

The response is a JSON object with four top-level fields:

- `data` is an array of APIKey objects, the keys on this page.
- `first_id` is a string or null and holds the first ID in `data`.
- `last_id` is a string or null and holds the last ID in `data`.
- `has_more` is a boolean that says whether more results exist in the requested page direction.

Anthropic's example response contains this key object in `data`:

```json
{
  "id": "apikey_01BcDeFgHjKmNpQrStUvWxYz",
  "created_at": "2024-10-30T23:58:27.427722Z",
  "created_by": {
    "id": "user_01WxYzAbCdEfGhJkMnPqRsTu",
    "type": "user"
  },
  "expires_at": "2024-10-30T23:58:27.427722Z",
  "key_type": "user",
  "name": "Developer Key",
  "partial_key_hint": "sk-ant-api03-R2D...igAA",
  "principal": {
    "type": "user_actor",
    "user_id": "user_01WxYzAbCdEfGhJkMnPqRsTu"
  },
  "scope": {
    "type": "workspace",
    "workspace_id": "wrkspc_01AbCdEfGhJkLmNpQrStUvWx"
  },
  "status": "active",
  "type": "api_key"
}
```

Eleven fields appear in it: `id`, `created_at`, `created_by` (with its own `id` and `type`), `expires_at`, `key_type`, `name`, `partial_key_hint`, `principal`, `scope`, `status` and `type`, whose value is `"api_key"`.

Two of these fields are easy to confuse. The `id`, which begins with `apikey_` in the example, identifies the API key object. The key value itself shows up in the example only in shortened form, as the `partial_key_hint` `"sk-ant-api03-R2D...igAA"`, with its middle replaced by an ellipsis.